A freelance developer is extending a packing list that renders in Claude as an MCP App. She writes her own JSON Schema and needs to know how to tell Claude which actions the open list offers.

That is the job of the `onlisttools` handler in the MCP Apps SDK. Set in the script of the view (one rendered instance of the app's UI), it returns an object with a `tools` array. Each entry defines one app tool, a tool that lets Claude change what the app shows. In TypeScript:

```ts
app.onlisttools = async () => ({
  tools: [
    {
      name: "add_item",
      title: "Add item",
      description: "Add an item to the packing list that is open in this view.",
      inputSchema: {
        type: "object",
        properties: { name: { type: "string", description: "The item to add" } },
        required: ["name"]
      }
    }
  ]
});
```

She also sets `oncalltool` to run each call and check its arguments, and passes `{ tools: { listChanged: true } }` as the second argument to the `App` constructor. App tools aren't available in every organization or conversation.